Every time game developer Lennart pressed Enter to start a second paragraph, Claude Code sent his half-written prompt. He began composing everything in a notes app first.

Claude Code's `Chat` context, the main chat input area, has default keys for this kind of editing:

- `chat:submit` (Enter) submits the message.
- `chat:newline` (Ctrl+J) inserts a newline without submitting.
- `chat:cancel` (Escape) cancels the current input.
- `chat:undo` (Ctrl+_ or Ctrl+Shift+-) undoes the last action.
- `chat:stash` (Ctrl+S) stashes the current prompt.
- `chat:externalEditor` (Ctrl+G or Ctrl+X Ctrl+E) opens an external editor.

Lennart now uses Ctrl+J for line breaks and Ctrl+G for very long prompts. If he rebinds `chat:externalEditor` in `~/.claude/keybindings.json`, the dispatch input in agent view (`claude agents`) is affected too, since it follows that action's single-keystroke bindings.